**Managing the service accounts inside a workspace**

Starting from a workspace, you can list its service accounts (GET) or add one (POST) at /v1/organizations/workspaces/{workspace_id}/service_accounts. Appending /{service_account_id} lets you read, edit or remove a single one, with `workspace_id` given by keyword. Listing yields `SyncPageCursor[BetaServiceAccountWorkspaceMember]`, removal yields `ServiceAccountRemoveResponse`, and adding, reading or editing yields `BetaServiceAccountWorkspaceMember`. The Anthropic Python SDK exposes these as `list`, `add`, `retrieve`, `update` and `remove` on its beta resource `client.beta.organization.workspaces.service_accounts`.

```python
# client: an Anthropic Python SDK client
page = client.beta.organization.workspaces.service_accounts.list(workspace_id)
result = client.beta.organization.workspaces.service_accounts.remove(
    service_account_id, workspace_id=workspace_id
)
```